The RocketReach connector for Claude can be used to find the right person at a company and get that person's email address and phone number. This is the first use named on its Claude marketplace listing. The lookup happens within the conversation and draws on the 700M+ professional profiles that the listing says RocketReach searches.